A tester at a small company that makes a remote music-lesson app installs a fresh build on a new Android phone. Video setup fails, and she notices that the phone never asked her to allow the camera or anything else.

The app is written in Flutter with the Zoom Video SDK. According to the Flutter troubleshooting guide in Zoom's partner-built Claude plugin, found in Anthropic's knowledge-work-plugins repository, the app should request runtime permissions before init or join. Runtime permissions are the ones a user grants while the app is running. The guide names three:

- camera
- microphone
- Bluetooth connect, on newer Android versions

This item appears among the guide's checks for SDK initialization failures. The tester's bug report can therefore ask the developers to confirm that these requests come ahead of `initSdk` and `joinSession`, and that Bluetooth connect is included on newer Android.